Olu is creating API keys for six tools that Claude will reach from Slack. To save time, he is tempted to give every key full permissions.

Claude Tag has a recommended access level for each category of connector (a credential of Claude's own for one tool), and most of them are read:

| Category | Recommended access |
| :- | :- |
| Knowledge and docs | Read |
| Data warehouse | Read |
| Monitoring | Read |
| Go-to-market | Read |
| Code | Read and write |
| Issue tracking | Read and write |

Olu should grant read-only wherever the table says read, because Claude can never exceed what the key allows. His Notion, Snowflake, Datadog and Salesforce credentials get read access. The code and issue tracking tools get read and write, since the work there includes things like opening pull requests on GitHub and filing tickets.